"Changes something?" is a yes-or-no field in `skill/templates/tool_spec.md`, the tool spec template of Anthropic's single-agent-loop-kit. The answer determines whether the tool is gated by approval. The template states:

```markdown
**Changes something?** yes / no. If yes, it goes behind the harness's approval step.
```

A tool marked yes is placed behind the approval step of the harness. Like the rest of the spec, the question is answered before the tool's code is written.